# Budget briefing: Claude Tag direct message usage that bills to the organization

Two kinds of Slack direct message (DM) with Claude Tag can draw on the organization's usage balance.

**Group DMs.** When members add Claude to a DM among several people, Claude uses its own service accounts and the organization pays. The organization-wide spend limit caps this work along with channel work, and each group DM is held to the **Default spend limit**.

**One-to-one DMs from members with no connected Claude account.** These members can use Claude for a limited time at the organization's expense. The period is granted once per member and begins with the first DM that Claude answers on the organization's bill. It ends at the first of three limits: 7 days, 50 sessions, or $50 of usage (or the **Default spend limit** if lower).

Such a DM bills only if every condition holds:

- The workspace is paired to the Claude organization.
- The toggle that restricts who can use Claude is off, its default.
- **Allow direct messages** is on, its default.
- Claude is on for the workspace, through **Enable Claude Tag in this workspace**, through **Respond in all channels** on the **Slack** page when the workspace follows it, or through **Respond in channels** where that single switch appears instead.
- The sender is a full workspace member and not a Slack guest.

If any condition fails, Claude doesn't act on the DM and no charge results.

**Where the limits stop.** The per-member limits don't reach group DMs. With no restriction set, a member without an account can ask there regardless. The restriction toggle has the wider reach: it applies in group DMs, and it governs both that member's one-to-one DMs and their channel use, which bills to the organization the same way.